# Decision Guide: Which Zoom Phone Opt-Status Endpoint?

The Zoom Phone API exposes the opt statuses of phone numbers through paths ending in `/phone_numbers/opt_status`. The inventory in the partner-built Zoom plugin (anthropics/knowledge-work-plugins, file `skills/rest-api/references/phone.md`) lists them for an SMS campaign, a user and an SMS consent. The identifier you hold decides which one to call.

**You hold a campaign ID and want to read.** Call `GET /phone/sms_campaigns/{smsCampaignId}/phone_numbers/opt_status` (`getNumberCampaignOptStatus`). It lists the opt statuses of numbers assigned to that campaign.

**You hold a campaign ID and want to change statuses.** Send `PATCH` to that same path (`updateNumberCampaignOptStatus`). It is the only opt-status path in the inventory with an update operation.

**You hold a user ID.** Call `GET /phone/user/{userId}/sms_campaigns/phone_numbers/opt_status` (`getUserNumberCampaignOptStatus`). The segment is the singular `user`, whereas the Users-tag endpoints and the user SMS session endpoints use `/phone/users/`.

**You hold a consent ID.** Call `GET /phone/sms_consent/{consentId}/phone_numbers/opt_status` (`getNumberConsentOptStatus`), which lists the opt statuses of numbers assigned to that SMS consent. The SMS Consent tag contains nothing else.

**Your question is about the campaign or its numbers.** Campaigns are listed by `GET /phone/sms_campaigns` (`listAccountSMSCampaigns`), and a single one is returned by `GET /phone/sms_campaigns/{smsCampaignId}` (`GetSMSCampaign`). To attach a number, use `POST /phone/sms_campaigns/{smsCampaignId}/phone_numbers` (`assignCampaignPhoneNumbers`). To detach one, use `DELETE /phone/sms_campaigns/{smsCampaignId}/phone_numbers/{phoneNumberId}` (`unassignCampaignPhoneNumber`).